A bootcamp's code-practice platform is getting an admin command with two modes: a careful one that saves only if nothing changed since the last read, and a `--force` one that saves regardless. The command is written in Python.

Claude Managed Agents (beta) maps these onto one method, `client.beta.agents.update`. Passing `version` makes the update conditional on the agent still being at that version; otherwise a 409 error comes back.

```python
updated_agent = client.beta.agents.update(
    agent.id,
    version=agent.version,
    system="You are a helpful coding agent. Always write tests.",
)
print(f"New version: {updated_agent.version}")
```

Leaving `version` out applies the change unconditionally, which suits the forced mode:

```python
unconditional_agent = client.beta.agents.update(
    agent.id,
    description="Writes and reviews code.",
)
print(f"New version: {unconditional_agent.version}")
```

In both cases the returned agent's `version` attribute holds the new version for the command to print.